Birdwatchers use a field app whose agent checks sighting records before it suggests a species. Its developer wants to try a lighter amount of reasoning for common birds and wonders how she would know that anything changed. The agent runs in Python on the Claude API with `claude-opus-5-6` and adaptive thinking.

Effort is the setting that changes how much Claude thinks, in either direction. The way to judge a change is to measure it. She runs a question, totals `response.usage.output_tokens` and `response.usage.output_tokens_details.thinking_tokens` over all the requests of that turn, adjusts effort, runs the question again and compares the counts. Comparing the printed reasoning text would mislead her, since summarized thinking doesn't show what the thinking cost. The thinking total is a portion of the output total, so the two numbers are read side by side.